**Someone sent me a link ending in `report.html#tab=summary` for our Claude eval hill-climb, with no table. Am I seeing less than the markdown version?**

Nothing is missing. That link opens the Summary tab of the full report viewer used in the `/claude-api hillclimb` loop, and the tab is exactly the per-round status table that also sits at the top of `narrative.md`. It adds two conveniences: the table is sortable, and the diff drawer, which shows the patch applied in a round, is one click away on a variant's row.

Because the content is the same, a round's chat update can give the one-line headline plus this link in place of the table. This holds for the full viewer only. With the lite report, the markdown table is pasted under the headline.